A firm that wants its practitioners to earn role-based Claude certifications should know who can take them. Anthropic makes the four credentials, which cover Associate, Developer and Architect roles, available to members of its partner network. A firm that is not yet a member has a route in, because it can submit an application to the Claude Partner Network.